Noor prepares a quarterly adoption review for the university department that rolled out Claude. Her Java reporting job matches add-ons by display name, and it cannot say how many labeled requests each person made or how many files moved through connected services.

Three Anthropic Java SDK releases added analytics data for these gaps. Version 3.23.0 (2026-12-16) added plugin IDs to organization plugin analytics, so she can match plugins by ID. Version 3.24.0 (2026-12-16) added each user's tagged request count to the analytics users report. Version 3.25.0 (2026-12-18) added connector file upload and download counts to user analytics.

Since her review uses all three, she upgrades the job to 3.25.0 or later. The plugin IDs come from organization plugin analytics, while the other two figures come from the user-level analytics.